The selection record is what the `supplier-quote-request` skill in Claude for Manufacturing keeps when a buyer chooses a supplier. It carries who decided, when, the bids that were on screen, the suppliers who had not responded, and whether the choice followed the skill's recommendation. When the buyer decides against the recommendation, the plugin's `approval-gates.md` file says the decision is recorded without argument. The shape of the record is defined in `contracts/supplier-bid.md`.